**What Hooks Are in Claude Code Plugins**

The plugin-dev toolkit, kept in the anthropics/claude-plugins-official repository on GitHub, contains a skill named hook-development, at version 0.1.0. Its subject is how to create and implement hooks for Claude Code plugins, and it gives particular attention to the advanced prompt-based hooks API.

A hook, in the skill's definition, is an event-driven automation script: it executes in response to an event in Claude Code. The skill names four purposes for hooks, which are validating operations, enforcing policies, adding context and integrating external tools into workflows.

Several of these jobs are tied to specific events. PreToolUse is the event for validating a tool call before it executes, and PostToolUse is the event for reacting to a tool's result. Stop and SubagentStop are where completion standards are enforced. SessionStart is where project context is loaded.

The skill's description also states when it should be used. The requests it lists are "create a hook", "add a PreToolUse/PostToolUse/Stop hook", "validate tool use", "implement prompt-based hooks", "use ${CLAUDE_PLUGIN_ROOT}", "set up event-driven automation" and "block dangerous commands". A user who mentions a hook event also falls within its scope. Nine events are named for that purpose: PreToolUse, PostToolUse, Stop, SubagentStop, SessionStart, SessionEnd, UserPromptSubmit, PreCompact and Notification.